**Questions and answers: extending a tool-using agent on the Messages API**

*I know code execution, web search and computer use. Are those all the tools Anthropic provides?*
No. Anthropic provides other tools beyond those three. The Tool reference lists every one of them, so it is the place to check which Anthropic-provided tools are available to an agent built on the Messages API.

*My agent needs data from several outside services. Do I have to define and run a tool for each one?*
You do not have to build them all. The Model Context Protocol, usually shortened to MCP, is a way of connecting Claude to outside services and data without defining and running every tool yourself.

*Where can I learn to build with MCP?*
Claude Academy has a course named Introduction to Model Context Protocol. Learners in it build both MCP servers and MCP clients.

*Which language does that course use?*
The servers and clients in Introduction to Model Context Protocol are built with the Python SDK.

*I would like code examples for building with tools.*
The Claude Cookbook has a Tools category with guides and code examples on that subject.

*How do these resources differ?*
The Tool reference tells you which tools Anthropic provides. The Claude Cookbook supplies guides and sample code for working with tools. The Academy's MCP course suits developers who want to connect Claude to outside services and data and who are ready to build servers and clients in Python.